Which models will let a parcel-label formatter keep its "no reasoning, just answer" switch? The developer runs it on Opus 4.7 today and is comparing newer options, including Fable 5.1.

The switch is `thinking: {type: "disabled"}`, and Claude API support for it depends on the model. Opus 4.8 and Opus 4.7 accept it. Fable 5, 5.1 and 5.2, Claude Opus 5.6, Claude Sonnet 5.6, Claude Opus 5.5 and Claude Sonnet 5.5 all return a 400.

For a move to Fable 5, 5.1 or 5.2, the developer leaves the `thinking` parameter out of the request entirely. On Claude Opus 5.5, Claude Opus 5.6 and Claude Sonnet 5.6, `thinking` is also omitted and depth is set with `output_config.effort`. Claude Sonnet 5.5 has its own off setting, `{type: "between_tools"}`, valid at effort `high` or below, with no other `thinking` field and no per-message effort change.